**Q: A colleague told me that a large Booz Allen team spent several months reviewing code with Claude Mythos. Is that how it went?**

Your colleague has the comparison reversed. At Booz Allen, which took part in Anthropic's earlier limited-access program for Claude Mythos models, a single analyst using Claude Mythos Preview reviewed eight production systems across 138 repositories in twelve days. The longer timeline is Booz Allen's own estimate of the alternative: it says a review at that scale would otherwise have taken several months with a larger team. Anthropic reported the example on November 30, 2026, in announcing Claude Mythos 5.2 in AWS GovCloud (US).